Getting the provider that manages an Anthropic organization as code onto a machine takes one line of configuration and one command. The configuration names the provider's address, and the initialization command then fetches it from the Terraform Registry. This holds for any configuration that carries that address, which identifies the Anthropic Terraform provider.

```hcl
source  = "anthropics/anthropic"
```

```sh
terraform init
```